After her company moves its container images to a new location, a site reliability engineer reapplies all the deployment files. New agent sessions keep pulling from the old address.

The Kubernetes tier of the Claude Agent SDK hosting cookbook warns about this case. The registry, held in the shell variable `$REG`, reaches the manifests through a substitution:

```bash
sed "s|REGISTRY_URL|$REG|g" "$f" | kubectl apply -f -
```

Agent pods get their image from a different place. The gateway spawns them, and it reads `AGENT_IMAGE` from the `agent-config` ConfigMap when it does. Re-running the `sed` over the manifests alone won't repoint them.

Whenever `$REG` changes, the ConfigMap has to be recreated as well. The command that creates it is:

```bash
kubectl -n claude-agent create configmap agent-config \
    --from-literal=AGENT_IMAGE=$REG/agent:latest \
    --from-literal=STANDBY_POOL_SIZE=2
```